**Q: If I'm moving into a field I barely know and need a full literature review, Falcon is the FutureHouse agent to use, yes?**

Yes, that is the use it is described as suiting. Falcon is FutureHouse's Claude-powered agent for deeper analysis and report generation. It has access to several specialized scientific databases, such as OpenTargets, and can produce comprehensive structured documents. For a thorough literature review or a high-level synthesis, Falcon delivers complete reports that include abstracts and conclusions. Anthropic's case study on FutureHouse calls those reports particularly valuable for researchers exploring new domains. A single specific question is closer to the role of Crow, FutureHouse's general-purpose agent for literature search and precise answers.